To get the bundled Zoom MCP servers running with a new or rotated bearer token, those servers have to restart with the updated environment. There are two ways to cause that, which are re-enabling the plugin and restarting Claude Code. The instruction appears in the CONNECTORS.md of the Zoom Plugin, a partner-built plugin in Anthropic's knowledge-work-plugins repository, and it covers every one of the plugin's tokens.